**Q: I've always assumed scvi-tools data must have a batch column and an HVG flag. Are those mandatory?**

They aren't, according to the scvi-tools data preparation reference in Anthropic's Bio-Research plugin, which files both under recommended rather than required. The first is `adata.obs["batch"]`, holding batch or sample identifiers. The second is `adata.var["highly_variable"]`, a boolean mask marking the highly variable genes (HVGs). The required contents are raw integer counts plus the `adata.obs` and `adata.var` metadata DataFrames, and the reference's basic setup passes no batch at all:

```python
scvi.model.SCVI.setup_anndata(
    adata,
    layer="counts"
)
```

HVG selection as a preparation step is still one of the reference's key requirements, and the mask is what it uses to subset the genes with `adata[:, adata.var['highly_variable']].copy()`.